Besides its customer-facing product, a furniture retailer's software group keeps a separate organization on Claude Models on Google Cloud (Anthropic managed) where its own analysts summarize supplier catalogs. An admin wants Anthropic's safeguards program for that in-house work and heads for the portal where terms are normally accepted.

That portal, the Verification Portal, is the wrong door for this case. On Claude Models on Google Cloud (Anthropic managed) and Claude Platform on AWS, a company that wants Enterprise Frontier Safeguards (EFS) for its own team's work in an internal organization contacts its Anthropic account team instead of using the portal. The portal, reached from the Claude Console's Grants or Programs page, is where an admin on these platforms accepts the terms when setting up to offer EFS to customers. For the analysts' organization, the admin's next action is a message to the account team.